Before connecting Claude to Benchling R&D data, a Benchling customer should check three things: that remote MCP is turned on for the Benchling tenant, that the tenant has Benchling AI (Deep Research) enabled, and that API access covers the V3 APIs with the AI Agents endpoint. Customers who satisfy all three can access the Benchling integration in Claude.